Code that inspects a Bedrock client's key needs a new property name after the TypeScript upgrade for Claude API version `2026-10-21`:

```typescript
// v0
const key = client.authToken;

// v1
const key = client.apiKey;
```

That move applies to `AnthropicBedrock`. A related v1 change covers both the AWS and Bedrock clients. When requests should be signed with AWS credentials instead of carrying a key, the option that clears the key is `apiKey: null`.